**Q: I'm nervous about deleting an old group in Claude Enterprise. Won't that kick those people out of our org and wipe the custom roles attached to it?**

Neither happens. Deleting a group (click the menu button to the right of it in Organization settings > Groups, then choose "Delete") leaves every member in your organization, and the custom roles that were assigned to the group are untouched. What does go away is the group's access to projects that were shared with it. Members lose those projects unless they can reach them another way, so check shared projects before deleting. Groups synced from an identity provider via SCIM can't be deleted in Claude.